**Does `--permission-prompts none` throw out my allow rules and just deny everything?**

No. In a Claude Code `claude -p` run with `--permission-prompts none`, your permission rules and your permission mode are evaluated first, so calls they approve go ahead. The flag affects what's left over: a call that still needs approval after that step is denied, and Claude Code doesn't ask the permission host about it. The permission host is the Agent SDK `canUseTool` callback or the MCP tool passed with `--permission-prompt-tool` that would otherwise answer.

One path to approval remains for those leftover calls. A `PermissionRequest` hook can allow them, and if it does, they aren't denied.